# Troubleshooting: `content_too_large` from web fetch on the Claude API

**Symptom.** A Messages API request using the web fetch tool returns a 200 response, but the fetch result block holds an error:

```json
{
  "type": "web_fetch_tool_result",
  "tool_use_id": "srvtoolu_a93jad",
  "content": {
    "type": "web_fetch_tool_result_error",
    "error_code": "content_too_large"
  }
}
```

The `tool_use_id` matches the `id` of the preceding `server_tool_use` block, whose `input.url` tells you which address was involved. Start there and work out what type of content the URL serves.

**If the URL is a PDF.** Adding the file would have taken the request beyond the PDF page or size limits. The new file is not judged alone: earlier PDFs and images in the conversation count toward the same limits. Remove those you no longer need and retry, since that can be enough for the fetch to succeed.

**If the URL is something other than text, HTML or PDF.** A ZIP archive is one example. The error can appear when the API estimates that the content is bigger than the space left in the context window. This estimate is not applied when the fetch originates from dynamic filtering, the feature in `web_fetch_20260209` and later in which Claude filters fetched content with code. That feature is available with Claude 4.6 and later models and Claude Mythos Preview; Microsoft Foundry deployments hosted on Azure lack it.

**A fix that won't work.** Lowering `max_content_tokens`, the parameter that truncates fetched content, does nothing to shrink a PDF. It applies to text and leaves binary content untouched. Even on text it is a rough bound, and real input token counts can land slightly off the number you set.